**Is there one switch that stops the no-prompt read-only tools on every MCP server? And what else does it change?**

Set `mcpPersistentAlwaysAllowEnabled` to `false`, before devices update to the Claude Desktop on 3P release that introduced unprompted read-only tools (20.3155.0). Claude then asks before using those tools on all servers, apart from in Auto mode and bypass permissions mode.

The switch reaches further than read-only tools. Built-in web searches also get a prompt, and Claude stops relying on the standing approvals that users granted for other tools in the Claude tab. Scheduled tasks lose those approvals as well, unless `mcpScheduledTaskApprovalLifetimeDays` is `1` or more. If you need prompts in Auto mode, use `"ask"` in a server's `toolPolicy`.